**The dd-checklist workflow**

In Anthropic's anthropics/financial-services repository, the private-equity skill dd-checklist lays out its work as five numbered steps. Step 1 scopes the diligence. Step 2 generates checklists for each workstream, meaning each area of review such as financial or legal. Step 3 covers status tracking, Step 4 maintains a red flag summary, and Step 5 produces the output.